`anthropic.NewClient()` called without a credential option searches in the same order in Go SDK v2 (Claude API version `2026-10-21`) as it did in v1:

1. `ANTHROPIC_API_KEY`
2. `ANTHROPIC_AUTH_TOKEN`
3. `ANTHROPIC_PROFILE`
4. the workload identity federation variables
5. the active profile on disk

The first one that is set becomes the client's credential. When both of the first two are set, the SDK logs a warning once.

```go
client := anthropic.NewClient()
```